To state a saving as fact for a specific Claude API project, a developer has to validate it on that project. A number measured elsewhere does not qualify, even when Anthropic measured it. Such a number still has a use: it signals the direction of an effect and its approximate size. That is the intended role of the savings figures from Anthropic's published runs, which serve as directional expectations and not as guarantees.